**`getSessionMessages` with a session store**

`getSessionMessages({ sessionStore })` in the TypeScript Claude Agent SDK returns the linked message chain that the agent would see on resume. That chain is post-compaction: auto-compaction replaces earlier turns with a summary, so a session with 503 raw entries in its `SessionStore` (the adapter that mirrors transcripts to external storage) may come back as 18 messages. Pre-compaction turns and metadata entries are available in the full raw history, which you read by calling the store's `load` method yourself:

```typescript
const entries = await store.load(key);
```